A customer success specialist, Hana, sees that a client has been accepted into an Anthropic enterprise program and is about to email them that customer-owned storage is ready.

She should check further first. In the beta User Profiles API, `BetaUserProfileEfsProgram` gives a user profile's standing in Enterprise Frontier Safeguards, and its `status` field is Anthropic's decision on the entity that the profile represents. It reads `pending` while the decision is awaited, `active` once Anthropic has approved the entity for the program, and `rejected` once Anthropic has declined or has removed the entity from the program.

An `active` status does not mean that any one feature is approved. The feature that is needed must be read in the object's `features` map, where customer-owned storage is keyed as `storage`. Hana looks at that entry before telling the client anything about it.